### Is the typed agent struct mandatory for every session?

*A sample I followed builds a whole `BetaManagedAgentsAgentParams` struct just to start a Claude Managed Agents session in Go. That seems heavy, and I don't care which version of the agent runs. Any shorter way?*

Yes. If the version doesn't matter to you, the agent's ID is all the session needs. The `Agent` field of `anthropic.BetaSessionNewParams` is a union, and its `OfString` variant accepts the plain ID:

```go
Agent: anthropic.BetaSessionNewParamsAgentUnion{
    OfString: anthropic.String(agent.ID),
},
```

The typed variant, `OfBetaManagedAgentsAgent`, is for sessions that require one specific version of the agent; it carries both `ID` and `Version`. Go SDK 2.16.0 and earlier spell that field `OfBetaManagedAgentsAgents`. With either variant, the agent must already exist, having been created through `client.Beta.Agents.New()`.